**How high can I set `max_tokens` in the Python SDK before I have to stream?**

Roughly 21k. The Anthropic Python SDK requires streaming for `max_tokens` values above about that level. The parameter caps how many tokens Claude can generate in a response, so a large cap affects how you have to make the call. For a plain, non-streaming Messages API request with a generous limit, 20000 stays under the threshold:

```python
client = anthropic.Anthropic()

response = client.beta.messages.create(
    model="claude-opus-5-6",
    max_tokens=20000,
    messages=[
        {"role": "user", "content": "Large input that uses most of context window..."}
    ],
)
```

Anything beyond approximately 21k needs to be sent as a streaming request.